The Anthropic SDKs, in current versions, share their credential order with the `ant` CLI but omit the CLI's platform steps. Older releases differ on one point. The Python SDK before 2.0, the TypeScript SDK before 1.0 and the PHP SDK before 1.0 try the active profile earlier than Workload Identity Federation. The TypeScript SDK before 1.0 also tries a `default` profile ahead of federation.